Priya maintains a small Python service and spends her Friday afternoons reading stack traces and patching the same kinds of mistakes by hand. She has heard that an AI program could plan its own steps, open the files and make the edits, but she has never built one and wants a guided first project.

The place to begin is the Claude Agent SDK Quickstart in the Claude Code docs. The Agent SDK is a Python and TypeScript library that gives her application the tools, agent loop and context management behind Claude Code. The Quickstart has her install the SDK, set an API key, and build a first agent that finds and fixes bugs in existing code. If she later ships that agent to customers, it should authenticate by API key: unless previously approved, Anthropic does not allow third-party developers to offer claude.ai login or rate limits in their products.